**I drew three different idle animations for my claude-desktop-buddy character. I believe one state can hold several GIFs. Is that true?**

That's correct. In the `manifest.json` of a claude-desktop-buddy character pack (the folder that defines a custom GIF pet), each value under `states` can be a single filename or an array of filenames. These two entries show both forms:

```json
"sleep": "sleep.gif",
"idle": ["idle_0.gif", "idle_1.gif", "idle_2.gif"],
```

Arrays rotate: each time a loop ends, the device advances to the next GIF. This is useful for an idle activity carousel, so that the home screen doesn't loop one clip forever.